**After I POST to `/v1/sessions` in Claude Managed Agents, what comes back? A full runnable example would help, I'm new to cURL.**

You get a JSON object containing the session's `id`, which looks like `sesn_abc123`. In this example, `HEADERS` is a bash array of the common `-H` options, including the Managed Agents beta header:

```bash
HEADERS=(
  -H "Content-Type: application/json"
  -H "x-api-key: $ANTHROPIC_API_KEY"
  -H "anthropic-version: 2026-10-21"
  -H "anthropic-beta: managed-agents-2026-04-01"
)

curl -X POST https://api.anthropic.com/v1/sessions \
  "${HEADERS[@]}" \
  -d '{
    "agent": { "type": "agent", "id": "agent_abc123", "version": 1 },
    "environment_id": "env_abc123",
    "async_tools": { "type": "enabled" }
  }'
# -> { "id": "sesn_abc123", ... }
```

Export `ANTHROPIC_API_KEY` first, and substitute your real IDs for `agent_abc123` and `env_abc123`. The agent must have been created beforehand with `POST /v1/agents`.